**`/v1/vaults`: two methods, two operations**

`/v1/vaults` is the top-level path for vaults in the Claude Managed Agents API (beta), and it carries no ID. Vaults are stores of credentials that Anthropic manages on a developer's behalf. The HTTP method selects the operation: `POST` runs CreateVault and makes a new vault, while `GET` runs ListVaults and lists vaults. Both calls need the `anthropic-beta: managed-agents-2026-04-01` header.

```
POST /v1/vaults   # CreateVault
GET  /v1/vaults   # ListVaults
```